# Review comments on a team's Claude Code setup for IntelliJ IDEA

A team proposes these rules for using Claude Code with the JetBrains plugin:

```text
1. Run in acceptEdits mode; Bash commands still prompt, so it is safe.
2. If acceptEdits is a concern, use auto mode.
3. A Read deny rule for .env guarantees Claude never sees it from the editor.
4. Block the plugin's code-execution tool.
```

**On rule 1.** In a JetBrains IDE, the `acceptEdits` permission mode may let Claude Code modify IDE configuration files that the IDE can execute automatically. That may allow bypassing the permission prompts for Bash execution, so the mode may be riskier than the rule assumes.

**On rule 2.** Auto mode, like `acceptEdits`, approves most edits inside the working directory without asking, except in protected paths. Consider Manual mode for edits instead. Add two habits: give Claude trusted prompts only, and stay aware of which files Claude Code can modify.

**On rule 3.** While connected, the CLI attaches the editor selection and the active file's path to every prompt, and the transcript shows `⧉ Selected N lines from <file>`. A `Read` deny rule for `.env` is the right way to exclude the file, but Claude Code applies it to the selected text and the open-file notice on a best-effort basis. Remove the word "guarantees".

**On rule 4.** The plugin exposes no such tool to the model. Its local MCP server, `ide`, shows Claude only the read-only `mcp__ide__getDiagnostics` (the name hooks see). The remaining tools are internal RPC for the CLI's interface and are filtered out of Claude's tool list.